The intake chat at a veterinary clinic already has its own request wrapper, with logging and a saved transcript. Its developer wants to stop uploading the entire conversation on every turn, but would rather keep that wrapper than adopt a new helper object.

Message threads, a beta feature of Claude's Messages API, work without the SDK's thread helper. A thread keeps a conversation on the server for a short time, so later requests carry only new messages. In Python, call the ordinary `client.beta.messages.create`, list `message-threads-2026-08-12` in `betas`, and pass the `thread` field on each request: `{"type": "create"}` first, then `{"type": "continue", "previous_message_id": ...}` with the latest response `id`. With cURL, the beta name goes in the `anthropic-beta` header.

The wrapper takes on two jobs: it holds the full history, and it replays that history in a new create request when a thread can't be continued.